**Appending reps to `results.jsonl`**

`results.jsonl` holds a variant's result rows in a `/claude-api hillclimb` run, where each variant is one version of the Claude-powered app under evaluation. Appending more reps (repeated runs of the cases) to this file tightens that variant's confidence interval. The baseline's `results.jsonl` should get additional reps too, so the comparison stays fair. After appending, rebuild the report, which recomputes from whatever rows are present. A new round directory is not needed.